**Q: My Claude Code session is partway through a dynamic workflow, with several subagents still working. If I background the session now with `←`, do they pick up where they left off?**

No. When a dynamic workflow still has subagents running, pressing `←` brings up the `Background this session?` dialog, which says how many subagents would stop. If you background anyway, those subagents stop. They start over from the beginning when Claude relaunches the workflow in the background session.

If the subagents are far along, choose `Stay` in the dialog to let them finish, and background the session afterward. Running `/tasks` shows everything that's running before you decide. Background sessions are the ones listed in agent view, the research preview screen opened with `claude agents`.